**`user.define_outcome`, `user.custom_tool_result` and `user.tool_result`: processed on receipt**

`user.define_outcome`, `user.custom_tool_result` and `user.tool_result` are three events that a client sends to a Claude Managed Agents (beta) session, and all three are processed on receipt. As a result, they are echoed back with `processed_at`, the timestamp set when an event finishes processing, already populated. Other events that you send behave differently: their `processed_at` is `null` for as long as they are queued behind earlier events.